**I searched the top level of `usage` for something about code execution and found only token numbers. Is it reported at all?**

It is, one level deeper. A Messages API response tracks use of Claude's code execution tool in `code_execution_requests`, which is nested inside the `server_tool_use` object under `usage`:

```json
{
  "usage": {
    "input_tokens": 105,
    "output_tokens": 239,
    "server_tool_use": {
      "code_execution_requests": 1
    }
  }
}
```

The full path is `usage.server_tool_use.code_execution_requests`. The token counts, `usage.input_tokens` and `usage.output_tokens`, are in the same `usage` object beside `server_tool_use`. For requests without `web_search_20260209` or `web_fetch_20260209` (or later), code execution is billed by execution time, and that time is tracked separately from token usage.